Priya, a freelance front-end developer, has an empty folder and an idea for a helper that reviews her code unattended. She wants to write it in TypeScript, run it straight away, and avoid wrapping the whole script in an async function.

The TypeScript version of the Claude Agent SDK, which builds autonomous AI agents, suits this. It needs Node.js 18.14 or later, and four commands set up a new project:

```bash
npm init -y
npm pkg set type=module
npm install @anthropic-ai/claude-agent-sdk
npm install --save-dev tsx
```

The second command puts `"type": "module"` in `package.json`, and that setting lets the agent script use top-level `await`, meaning `await` outside any function. The third installs the SDK itself. The last adds tsx as a development dependency; tsx runs TypeScript files directly. When an install succeeds, npm prints `added N packages`.